An operations coordinator keeps a shared folder of company write-ups and wants to tell at a glance which company each file covers and when it was written. The initiating-coverage skill in Anthropic's financial-services repository tells Claude to save the output of Task 1 (Company Research) under a set pattern:

```
[Company]_Research_Document_[Date].md
```

The name starts with the company, continues with `Research_Document`, and ends with the date, all joined by underscores. The `.md` extension marks a Markdown file. The skill illustrates the pattern with this example:

```
Tesla_Research_Document_2024-10-27.md
```

There the date appears as year, month and day separated by hyphens. With this convention, the coordinator can read the company and date from the file name without opening the 6,000-8,000 word document.